**Questions and Answers on the Hermoso SEO & AI Search Plugin for Claude**

These answers report what the Claude marketplace listing for Hermoso SEO & AI Search says about the plugin.

**Can it show how AI assistants treat a brand?**
The listing says that it can. For the questions that a brand's buyers ask, the plugin lets the user see whether AI assistants mention the brand in any of three ways: by naming it, by citing it or by recommending it.

**Does it examine individual pages?**
Yes. Any page can be audited, according to the listing, and the audit is aimed at search and at AI answers.

**Where can it submit a page?**
Google, Bing and IndexNow are the three places to which the listing says the plugin submits pages.

**Will it publish or alter anything without asking?**
The listing says that it will not. Each publish and each change is previewed, and it runs only once the user has approved it. A change that the user has seen in preview but has not approved does not run.

**Which capability fits which need?**
Someone who wants to know whether AI assistants recommend their brand to buyers would look at the name, cite and recommend check. A site owner with a question about one particular page would use the page audit. When the aim is to put pages in front of Google, Bing or IndexNow, page submission is the relevant capability.